Claude Fable 5.2's input and output types are summarized as text and images → text. A request to `claude-fable-5-2` can therefore contain written content, images, or both, and what the model returns is text. An image of a chart sent with a written question about it, for example, gets a written answer.